Transport Bindings is an in-scope area of the Model Context Protocol (MCP) Transports Working Group. It covers framing, delivery, request and envelope metadata, cancellation and termination, connection lifecycle and backward compatibility. The behavior of MCP transports is included too, both those that exist now and future ones. The line between a transport binding and core protocol semantics is defined by the transport overview in the current MCP specification.